**Taking lines away: what each email setting does on self-hosted Claude Managed Agents**

One way to understand a configuration is to remove its parts one by one. The block below, from the settings file of a self-hosted Claude Managed Agents server, lets risk detection send email. Risk detection is the feature that reports new high-risk sessions found by a daily check and reports when it pauses an agent. The SMTP password is set separately in the environment as `CMA_MAIL__PASSWORD`.

```yaml
mail:
  host: smtp.example.com
  port: 587
  from: cma-server@example.com
  recipients:
    - alerts@example.com
  username: mailer
console:
  url: https://cma.example.com
```

*Remove `port`.* Nothing changes. The server falls back to `587`, and no other email setting has a default to fall back on.

*Remove `host`, `from` or `recipients`.* The server doesn't start. These three are the required minimum, and once any `mail` setting besides the password is present, all of them must be there.

*Remove `username` and keep the password.* The server can't send email, and in some cases it doesn't start either. Removing both the username and the password is a valid configuration, suited to an SMTP server that needs no sign-in.

*Remove the `console` section's `url`.* Alerts still go out but carry no link, because `console.url` has no default. When present, the value is the address where people open the console on the server. It uses `https` and has no path, with plain `http` working only for `localhost` or a loopback address.

*Remove the whole `mail` block and leave `CMA_MAIL__PASSWORD` in the environment.* The check for the three required settings isn't triggered, since the password is the one `mail` value exempt from it. A password with no username is still half of a pair, so the warning about setting only one of them applies.